A team already running Claude Opus 5.5 alone at `high` effort, and wanting more defects found, had two measured upgrade prices on Anthropic's internal defect-search benchmark. Paying 1.5 times as much ($357 USD per run) gained 1.6 points, for a mean F1 of 0.866. Paying 2.4 times as much ($563 USD) gained 5.9 points, for 0.909. Both options are the same model without subagents on Claude Managed Agents, at `low` and `high` effort respectively: Claude Fable 5.2, tested ahead of its release.